How can streaming code tell that the monthly spend cap ended a Claude API response midway? Catching the class for that error code doesn't work on an error event, the in-stream error that the API sends after the stream has begun. The code, when the event has one, must be read from the error and tested for equality. The same approach applies to any other code. For the spend cap, the target is `ErrorCode::EnforcedSpendLimitReached` in Rust, `anthropic.ErrorCodeEnforcedSpendLimitReached` in Go, `:enforced_spend_limit_reached` in Ruby, and otherwise the string `"enforced_spend_limit_reached"`.